**Q: What does Stairwell actually do with Claude?**

Stairwell is a small cybersecurity company based in North America and a Claude Platform customer. Anthropic's case study on the company says Stairwell uses Claude to analyze and summarize complex security data. That work helps protect companies from sophisticated cybersecurity threats. It also gives those companies the confidence to know three things about malware, meaning malicious software: if it has ever been on their systems, when it was there, and where it was. The phrase covers a system's past as well as its present, since the case study speaks of malware that "has ever been on their systems."